**Q: Got `Cannot tell whether the resource exists` from the Anthropic Terraform provider on Bedrock. What triggers it, and did my resource drop out of state?**

Your resource is still in Terraform state. With `platform = "bedrock"` (Claude Managed Agents on Amazon Bedrock), a run that reads or deletes a resource stops with this message in two situations:

1. Your AWS account doesn't have Claude Managed Agents in the region set by `aws_region`.
2. The Amazon Bedrock project named by `workspace_id` doesn't exist. The provider never checks for the project's existence, so a wrong ID can surface this way.

In both cases the state entry is kept. Review `aws_region` and `workspace_id` in the provider block, then rerun the command.